**Q: So Grant Guardian scores each applicant and tells the funder whether to approve the grant?**

It doesn't. Grant Guardian, the Patrick J. McGovern Foundation's Claude-based tool for reviewing nonprofit finances, produces neither a yes-or-no decision nor a single composite score. Nick Cain, the foundation's Vice President of Strategy & Innovation, said: "We do not position or expect the tool to be used as the deciding factor." He explained the aim this way: "We're trying to standardize the process of identifying areas where you need to clarify or have deeper conversations with the nonprofit you're considering supporting." According to Anthropic's case study, this approach allows direct comparison across grant applications while human judgment stays at the center of funding decisions.